A developer at a regional grocery chain has been deleting material from her business-questions agent out of worry about size. Gone so far are the staffing and logistics schemas, a large dataset and most of the worked examples.

With Agent Skills she can restore all of it. A Skill is a filesystem directory of instructions (`SKILL.md`) and bundled files, used by supported models such as `claude-opus-4-7`. Files consume no context until accessed, so there is no practical limit on bundled content: dozens of reference files, large datasets, comprehensive API documentation or extensive examples can all be included.

If a question needs only the sales schema, that is the one file Claude loads, and the rest stay on the filesystem at zero tokens. A reference file does use context once read. In Managed Agents, the Skill goes in the agent's `skills` array or loads from a GitHub repository mounted on the session.